**Q: Yesterday my `btgt_` ID worked; today the Claude Tag API says `404`. The ID hasn't changed. What happened?**

A `btgt_` ID identifies a Bundle target, the record of attaching a Claude Tag Bundle, which names a channel or workspace. In the Claude Tag API (beta, Claude Enterprise organizations only), a valid target ID returns `404` in three situations: the target belongs to another Bundle, it was detached, or the channel or workspace that it names isn't set up in Claude Tag anymore. If your path still uses the same Bundle, check the last two.

Credentials (`apc_`) and domain entries (`apr_`) follow a related rule. A valid ID of either kind returns `404` when the Bundle in the path doesn't hold it.